**Quick sanity check for an internal wiki: five new Claude models means five migration guides to link, right?**

No, you need four links. The Claude Platform documentation covers five models in four migration guides, because two of the models share one:

| Guide | Models covered |
|---|---|
| Claude Fable 5.2 and Claude Mythos 5.2 migration guide | Claude Fable 5.2, Claude Mythos 5.2 |
| Claude Opus 5.6 migration guide | Claude Opus 5.6 |
| Claude Sonnet 5.6 migration guide | Claude Sonnet 5.6 |
| Claude Haiku 5.5 migration guide | Claude Haiku 5.5 |

If your wiki lists models one per row, the Fable and Mythos rows will point at the same guide.